A music-tour logistics agent is dropping its old venue-booking integration, while the calendar and chat integrations stay. The developer needs to wipe each tour manager's token for that one service and leave the other logins alone.

On Claude Managed Agents (beta, header `managed-agents-2026-04-01`), each tour manager has a vault, a collection of that user's credentials for third-party services. Archiving the whole vault would cascade to all of its credentials, which is too much here. A narrower endpoint targets one credential:

```
POST /v1/vaults/{id}/credentials/{cred_id}/archive
```

Here `{id}` is the vault and `{cred_id}` is the venue-booking credential. The call purges that credential's secret payload. Its key, either `mcp_server_url` or `secret_name`, remains visible. Because credentials are re-resolved periodically, sessions already running pick up the archival without a restart.